Two engineers at a car-sharing company disagree in code review. One wrote a `for` loop in Go that sends messages to Claude, runs whichever fleet lookup it asks for and repeats. The other says the loop should be deleted.

With the Anthropic Go SDK, the reviewer has the default on her side: the tool runner (`BetaToolRunner`, in beta) is recommended over a hand-written loop, since it manages the back-and-forth of tool use automatically. A manual loop is the choice in three situations:

- A person has to approve a tool call before it runs.
- The code needs custom logging.
- Tools execute only under certain conditions.

Fleet lookups that always run, unlogged and unapproved, match none of these, so `client.Beta.Messages.NewToolRunner` replaces the loop. One separate exception applies: async tools also need a manual loop, because the runner doesn't support them.